**Decision guide: choosing a search strategy by query type (enterprise-search plugin)**

The search-strategy skill in Anthropic's enterprise-search plugin has Claude sort each user question into one of seven query types, and the type determines the search strategy.

| If the question looks like | Type | Then |
|---|---|---|
| "What did we decide about X?" | Decision | Put conversations (chat and email) first and look for conclusion signals |
| "What's the status of Project Y?" | Status | Favor recent activity, task trackers and status updates |
| "Where's the spec for Z?" | Document | Start with Drive, the wiki and shared docs |
| "Who's working on X?" | Person | Search task assignments, message authors and document collaborators |
| "What's our policy on X?" | Factual | Put the wiki and official docs first, then confirmatory conversations |
| "When did X happen?" | Temporal | Use a broad date range and look for timestamps |
| "What do we know about X?" | Exploratory | Search broadly across all sources and synthesize |

A second choice arises when the sub-queries are written: whether to use semantic search, in which the query is a natural language question or description, or keyword search, in which it is a set of exact terms.

Semantic search is the skill's preference in three cases: the question is conceptual ("What do we think about..."), the exact keywords are unknown, or the query is exploratory.

Keyword search is preferred in three other cases: the query contains known terms, project names or acronyms, the user quoted an exact phrase, or the query leans heavily on filters such as `from:`, `in:` and `after:`.